An intern named Farah saw an unfamiliar prompt listing company settings when Claude Code started. Unsure what one entry did, she said no, and the program quit:

```text
Managed settings were not approved; exiting without applying them.
```

She worries that she has locked herself out. Her organization's server-managed settings include some that need her approval in Claude Code's security approval dialog, and declining makes Claude Code exit without applying them. A declined dialog isn't remembered, so it appears again at the next start. Because she is unsure about a listed setting, Farah should ask whoever maintains the organization's managed settings before approving. Once she has an answer, she starts Claude Code again and approves the dialog to continue under her organization's settings.